Late on a Friday, a theater box office bot got a reply that ended with a label its developer had never handled. The reply held two seat-reservation calls that looked fine, and the developer's fallback branch was about to execute them anyway.

The bot uses strict tool use on the Claude API with `claude-opus-5-6`: each tool definition carries `strict: true`, so inputs follow its JSON Schema. The unfamiliar label is the stop reason `schema_enforcement_failed`. It appears in rare cases, after a strict call fails to match its schema or names a client tool absent from the request.

Handling is simple. Throw the whole response away and run none of its calls, including the ones that look valid. The schema guarantee for `input` and `name` holds when the stop reason is `tool_use`, so the fallback branch must not book any seats.